Turning agreement between policy proof and policy enforcement into a check on every OpenShell upgrade would take a table of rule shapes fed to both sides, with the enforcer's Rego evaluated at the pinned version, the method of OpenShell's `runtime_parity` test. That is a proposal, prompted by a design that depends on both reading policies alike and by one disagreement discovered manually. What the openshell-policy quickstart in claude-quickstarts has today is narrower: samples of the enforcer's behaviour from `make enforce-check`, and the prover's answers pinned in `test_real_prover.py`.